On Monday morning, Marcus's demo of a Model Context Protocol (MCP) client stops working. He had been tracking the latest commits of a prototype extension, and a field changed over the weekend with no warning.

For an Experimental extension this is permitted. SEP-3392 (Extension Lifecycle, created 2026-09-25) says that Extension Maintainers, the people listed in the repository's `MAINTAINERS.md`, MAY merge any change at this stage, breaking ones included, without notice, deprecation or Core Maintainer review. Core Maintainers can also archive an Experimental extension, or a whole `experimental-ext-<name>` repository, at any time.

Implementers MUST NOT expect two revisions of an Experimental extension to be compatible, and they SHOULD pin to a tag or commit. Marcus should pick the tag or commit that his demo worked against, pin to it, and move forward only after checking what changed.